**Q: My tool produces a chart, and I'd like Claude to see it. I was under the impression that tools in the SDK tool runner can only hand back text. True?**

Text isn't the only option. With the tool runner, the beta helper in the Claude SDKs that runs tools when Claude calls them, a tool returns either a string or content blocks, depending on the SDK's tool signature. Content blocks can be text, image or document blocks, so results can be multimodal. Where your SDK's signature allows content blocks, the chart can go back as an image block. If the tool returns a plain string, that string becomes a single text content block.